**Worked example: timing three Claude API calls over one long book**

Prompt caching in the Claude API stores part of a prompt so that later requests can reuse it. The Claude Cookbook prompt caching tutorial, published August 14, 2024, measured the effect with the Anthropic Python SDK and `claude-sonnet-4-5`. Its input was the text of Pride and Prejudice, about 187,000 tokens, followed by the question "What is the title of this book? Only output the title."

The experiment had three steps.

1. **Baseline.** The book went into a user text block with no `cache_control` field. `claude-sonnet-4-5` processed all of the roughly 187k input tokens normally, and the call took 6.86 seconds.
2. **Cache creation.** The same block was sent with caching switched on:

```python
{
    "type": "text",
    "text": str(TIMESTAMP) + "<book>" + book_content + "</book>",
    "cache_control": {"type": "ephemeral"},
}
```

Here `book_content` holds the novel and `TIMESTAMP` is `int(time.time())`, set once at the start. This call still had to process every token, and it also stored them in the cache. It finished in 5.96 seconds, close to the baseline.

3. **Cache hit.** The request was repeated with the same `cache_control`. It read the book from the cache and returned in 3.66 seconds. Dividing 6.86 by 3.66 gives the reported speedup of 1.9x.

The token counts on the third call show where the book went. The response listed 16 regular input tokens, 8 output tokens and 187,347 cache read tokens. The novel was counted in `cache_read_input_tokens` and did not appear in `input_tokens`.

At least two calls are needed before caching pays off. The first request carrying `cache_control` writes the entry, and only the requests after it that use the same `cache_control` read from that entry and run faster.